**Zoom and Gong in the Common Room plugin**

Call transcripts and analysis reach the partner-built Common Room plugin (GitHub repository anthropics/knowledge-work-plugins) through an optional connector, and two tools are named for that role. The plugin includes Zoom, via MCP, as the server for it. Gong appears as the other option rather than as an included server. The category covering both is Conversation intelligence, written in plugin files as the placeholder `~~conversation intelligence`.